To get Claude Messages API responses without the search results that Claude's completed filtering code has already used, check the tool version first. The basic version, `web_search_20250305`, and the version that introduced dynamic filtering, `web_search_20260209`, do not accept the control for this. A workflow on either one has to change the tool's `type` to `web_search_20260318` or later and then add `response_inclusion` with the value `"excluded"`:

```json
{"tools": [{"type": "web_search_20260318", "name": "web_search", "response_inclusion": "excluded"}]}
```

Direct search results, and results from code execution that paused before finishing, are returned regardless.